`web_fetch_requests` is an informational counter in Claude Managed Agents, found in the `server_tool_use` counts of the `session.usage` event. It currently always reads 0, because web fetch is not metered. A zero there says nothing about whether the agent fetched pages. The other count in `server_tool_use` is `web_search_requests`.